A continuous endpoint measured at several timepoints can be analyzed using all available data, with no missing values imputed, under the assumption that data are missing at random (MAR). The method fitting that description is the Mixed Model for Repeated Measures, or MMRM. It is among the options the clinical-trial-protocol skill in Anthropic's anthropics/healthcare repository gives for Missing Data Handling, Section 9.4.10, where endpoint and design drive the selection and a rationale drawn from expected patterns and published literature must accompany it.